The render-farm assistant at an animation studio should remember which scenes crashed last week and why. The studio uses Claude Platform on AWS and had planned to host the agent's execution environment itself.

Memory stores suit the goal: this Claude Managed Agents feature carries things like prior mistakes and project conventions from one session to the next, and it is in beta for all models on Claude Platform on AWS. The hosting plan conflicts with it, though. On this platform, a session on a self-hosted environment can't attach a memory store, so sessions that need the crash history must run on an environment that isn't self-hosted.

Headers need care too. Memory store calls use `agent-memory-2026-07-22`, and sending `managed-agents-2026-04-01` alongside it returns a 400 error. Session endpoints, including the request that attaches a store, use `managed-agents-2026-04-01`.